Phase 1 (Mine) of the `oncall-setup` skill in Anthropic's oncall-kit starts with one scope-and-consent question, asked before Claude reads anything. The message names exactly what will be read: the pager's incident history, incident threads and alert traffic in the named bound channels, and any postmortem docs the user points to. It offers a 30, 60 or 90 day window and asks for exclusions. The skill tells Claude to honor exclusions absolutely, not to quote individuals or read unnamed channels, and to say what it actually covered if retrieval falls short of the agreed window.